Two pieces of work sit on Lena's desk at a bike-share operator. One is the repair-dispatch client, already in production on Claude Managed Agents, which waits for `session.status_idle` before running its tools. The other is a route-rebalancing assistant with no code yet. She would like both agents to stay responsive during slow lookups.

Async tools, which let the agent continue while calls run, suit the new assistant: they are meant to be turned on for new sessions and deployments, with `async_tools` set to `{"type": "enabled"}`. For the dispatch client, she should leave them off. They change how a client must answer calls. The session stays `running` while anything else can continue, so the idle event that her loop waits for might never come.

If she later converts that client, "Update an existing client" in the async tools docs is the thing to read before changing it.